Whenever Gwen, an office manager, clicks her newsletter cleanup button, nothing tells her that it worked. Her developer, Aziz, wants a chat reply for her, an alert when something needs attention and a diagnostic line for himself.

In the Claude Agent SDK email-agent demo, the `ActionContext` passed to a TypeScript action handler (the function behind a one-click Action) covers all three. `addUserMessage`, `addAssistantMessage` and `addSystemMessage` inject messages into the chat. `notify(message, { priority?, type? })` sends a notification, with priority `"low"`, `"normal"` or `"high"` and type `"info"`, `"success"`, `"warning"` or `"error"`. `log(message, level?)` writes at level `"info"`, `"warn"` or `"error"`.

```typescript
context.addAssistantMessage("Archived your old newsletters.");
context.notify("One newsletter was skipped", { priority: "low", type: "warning" });
context.log("Skipped a missing email", "warn");
```

The spellings differ: `notify` uses `"warning"`, while `log` uses `"warn"`.